No harm comes from signing the same Claude Enterprise member out twice. If nothing remains, the response is still a 200. If the person has since picked up a session, a trusted device, or an OAuth token, the repeat ends it. Repetition is also the fix for a 503, which signals that a required service is temporarily unavailable: the earlier progress is kept and the new attempt finishes the job. This retry behavior belongs to `POST /v1/organizations/users/{user_id}/sign_out`, in beta on the Admin API.